**Q: A coworker can read about and use self-hosted Claude Managed Agents, but I can't, even though we're at the same company. Do I have to file my own request?**

Possibly not. Access to self-hosted Claude Managed Agents is granted by request, and the request goes through your Anthropic account team. If your coworker's Claude Console organization already has access and you are a member of that organization, you don't need a new request. Sign in to the Claude Console at https://platform.claude.com, switch to that organization, and reload the page you were trying to view. Check which organization is selected, because access belongs to the organization. If none of your organizations has access, ask your Anthropic account team for it.